**Where do provider details and `availableModels` go in the Enterprise Admin Console?**

Both belong on the **Connection** page. When you move Claude Code managed settings into the console, check that the page has your provider, region, project or resource, base URL, and custom request headers. The `availableModels` setting becomes the **Model list** on that same page. For the default that you used to set with `model`, put that model first in the **Model list**. While a developer is signed in to your organization from Claude Code, model requests go to the provider or gateway that this page names.